Halfway through filling a deck, a private equity associate discovers that slide nine needs a figure nobody collected, and she has to stop and backtrack. She wants an order of work that surfaces such problems earlier.

The content mapping workflow in the Content Mapping Reference, a file of the pitch-deck skill in Anthropic's Pitch Agent plugin (repository anthropics/financial-services), sets out four steps. First, inventory the source data by listing everything available. Second, match that data to the template's sections. Third, identify gaps between the data and the template. Fourth, resolve those gaps before populating the template. Because gap resolution comes ahead of any filling in, a figure that the template requires but the sources lack is dealt with before work on the slides begins.